**Flow, cases x reps, grader, model, build time**

These five items open any page built by hand alongside `report.html` in the `claude-api` skill's eval and hillclimb tooling. Reps are repeated runs of the same case. Of the flow, cases x reps, grader and model, only those that exist so far are listed. One plain sentence follows, describing what the page shows. Where a score appears, the opening also explains what it measures and which way is better.